A wine school's study tool sends Claude long essays on growing regions. Its developer assumes that short references require cutting each essay up beforehand, and that paragraph-length references would need a second, coarser copy of the same text.

With citations in the Claude API, one copy serves both needs. Once documents are supplied with `citations.enabled=true`, the API processes them before Claude responds by splitting the contents into pieces called chunks. Chunks define the minimum granularity of a citation. Plain text documents and the text extracted from PDFs are chunked into sentences. Claude can then cite a single sentence, such as one naming a grape variety, or chain several consecutive sentences to cite a paragraph or longer passage on soil and climate.

Custom content documents are the exception: their blocks are used as provided, without further chunking.